**Lab session: touring `client.files` with a single photo**

For this lab, install the Anthropic Python SDK at 0.124.0 or later and place a PNG named `photo.png` in the working directory. The Claude Files API is out of beta, so no beta header is sent. The lab cannot be run on Amazon Bedrock or Google Vertex AI.

**Part A: store the picture and ask about it.** The upload takes a `(filename, content, content_type)` tuple. The Messages API call then pairs a text question with an `"image"` block that carries the new ID.

```python
import anthropic

client = anthropic.Anthropic()

image_file = client.files.upload(
    file=("photo.png", open("photo.png", "rb"), "image/png"),
)

response = client.messages.create(
    model="claude-opus-5-6",
    max_tokens=16000,
    messages=[{
        "role": "user",
        "content": [
            {"type": "text", "text": "Which objects appear in this photo?"},
            {"type": "image", "source": {"type": "file", "file_id": image_file.id}},
        ],
    }],
)
```

**Part B: find it among the stored files.**

```python
for f in client.files.list():
    print(f"{f.id}: {f.filename} ({f.size_bytes} bytes)")
```

Direct iteration paginates automatically and reaches every page. Appending `.data` would limit the printout to the first page.

**Part C: inspect it by ID.**

```python
file_info = client.files.retrieve_metadata(image_file.id)
print(file_info.filename)
print(file_info.mime_type)
```

The two attributes report the file's name and its MIME type.

**Part D: remove it.**

```python
client.files.delete(image_file.id)
```

The lab has exercised four of the five `client.files` methods: `upload`, `list`, `retrieve_metadata` and `delete`. The fifth, `download`, accepts a file ID string just as `retrieve_metadata` and `delete` do, but it was left out because it serves only files created by the code execution tool or skills, and `photo.png` was uploaded by the developer.